A neighborhood newsletter generator in Ruby starts with a short weekend-weather lookup and ends with a long write-up. The developer set a 1,024-token output cap for the lookup and wants more room afterward without building a second runner.

The tool runner (beta) in the Claude SDKs allows the output token limit to change during the loop. In Ruby, `runner.params.update(...)` alters request parameters in place:

```ruby
runner = client.beta.messages.tool_runner(
  model: Anthropic::Model::CLAUDE_OPUS_5_6,
  max_tokens: 1024,
  tools: [GetWeather.new],
  messages: [{role: "user", content: "Write a weekend weather column for San Francisco."}]
)

runner.next_message
runner.params.update(max_tokens: 2048)
runner.run_until_finished
```

`GetWeather` is the app's tool class. Other mid-loop changes exist too, depending on the SDK: appending messages, retrying a turn, and editing a tool result before it's first sent. Content that the runner has already sent is different, and editing it should be avoided.